**Why don't I see sort or merge options in my Claude Docs table menu?**

Both appear only under certain conditions in the cell menu, which opens with Shift+F10 in a table cell (Fn+Shift+F10 on a Mac laptop).

"Merge cells" shows up when more than one cell is selected. "Sort column ascending" and "Sort column descending" show up when the table has at least two rows below its header row and no cells merged across rows. A table with a single row under the header won't offer them. Sorting uses the column the cursor is in, so put the cursor there before you open the menu.